To assess aggregation-related developability of a designed protein, the thresholds reference of the binder-gauntlet skill names tools in several groups. SAP (spatial aggregation propensity) comes with the Developability Index, Aggrescan3D 2.0 works from structure, and CamSol, Protein-Sol and NetSolP work from sequence. β-aggregation is covered by TANGO and by a method that flags any proline-free run of ≥ 5 consecutive residues whose windowed propensity exceeds a threshold, with window 5 for ≤ 75 residues and 7 for ≤ 175. That method is AGGRESCAN.